**The button `value` in Zoom chatbot message cards**

`value` is something every button in a Zoom chatbot message card must include, according to the team-chat skill of the partner-built Zoom plugin for Claude, which lists this among its common pitfalls. A message card is the Chatbot API's card-like JSON message, and its buttons live in `actions` blocks. The skill words the rule as follows:

```text
Buttons must include a `value` you can route on when you receive an interaction webhook.
```

The app uses that `value` for routing once the interaction webhook arrives.